Existing JSON Schema validators can handle enum patterns that follow the official JSON Schema specification, and that was one motive for reworking enums in MCP (Model Context Protocol) elicitation. Another was covering every combination of single or multiple choice with plain values or display names. Client cost was addressed by an implementation in fast-agent, where building a group of checkboxes instead of a single checkbox took minimal extra overhead. These points form the rationale of SEP-1330, created 2025-08-11. The proposal is kept as a record of the accepted design, while binding requirements live in the current MCP specification.